Checking carries over from one model to another, and raw capability does not. A developer running an eval to make a Claude-powered app cheaper can use this to judge whether a team of models deserves a look. If the work ends in something that can be seen and verified, a team design is worth a task-shape preflight, the check that gates any multi-model topology. This is the exception for tasks with a visible, checkable artifact, one of a few documented departures from the usual answer of "never".